**Matching a Claude Code subagent's behavior to a permission mode**

To have a custom subagent in Claude Code ask before acting, give it `permissionMode: default`. If it should edit files and run common filesystem commands without asking, limited to paths in the working directory or `additionalDirectories`, the value is `acceptEdits`. Review of commands and protected-directory writes by a background classifier comes from `auto`. Skipping permission prompts corresponds to `bypassPermissions`, which a subagent gets only if the main conversation already runs that way. Keep in mind that the main conversation's own mode can override the choice.

```yaml
permissionMode: auto
```